**Q: I assumed that updating a memory store's metadata in the Claude API overwrites the whole map, so I've been resending every key each time. Is that necessary?**

No. On the beta Update a Memory Store endpoint (`POST /v1/memory_stores/{memory_store_id}`), the `metadata` body parameter, an optional map or null, describes changes to apply to the existing metadata. A key you omit keeps its current value. Giving a key a string adds it, or replaces its value if it already exists. Giving a key `null` removes it.

```json
{"metadata": {"team": "billing", "old_tag": null}}
```

This body sets `team`, deletes `old_tag` and leaves all other keys alone. Because omitted keys survive, dropping a key from your request will not delete it; you need the explicit `null`.